**Q: Which share events does the listener in the Zoom plugin's Windows example handle? Signatures, please.**

`MeetingShareCtrlEventListener`, the share event listener in the Zoom Meeting SDK example from the partner-built Zoom plugin (Anthropic's knowledge-work-plugins repository), overrides six callbacks of `IMeetingShareCtrlEvent`. All of them return `void`.

- `onSharingStatus(SharingStatus, unsigned int userId)` handles changes in sharing status.
- `onLockShareStatus(bool bLocked)` logs "LOCKED" or "UNLOCKED".
- `onShareContentNotification(ShareInfo*)` logs a content change when the pointer isn't null.
- `onMultiShareSwitchToSingleShareNeedConfirm(IShareSwitchMultiToSingleConfirmHandler*)` concerns the switch from multi-share to single-share, and its body holds only a comment.
- `onShareSettingTypeChangedNotification(ShareSettingType)` logs that a share setting changed.
- `onSharedVideoEnded()` logs that the shared video ended.

The SDK types in these signatures belong to the `ZOOMSDK` namespace.